Time to first token, or TTFT, has two components on a Claude API request. One is a floor that depends on the model handling the request. The other is the time needed to read whatever part of the prompt is not cached. Their sum is how long after the request is sent the response starts, and the clock stops even when that first token is thinking.